Kenji, a data engineer at a game studio, asks Claude in a Slack channel to read player records from Firestore with Google's client library. The script's gRPC calls are refused, though the permissions are in place.

This is expected in Claude Tag when the Google Cloud connection has **Block requests that mint new credentials** selected, which is the default. Besides refusing calls that it recognizes as creating keys or tokens, that setting refuses gRPC calls.

The fix is to have Claude use the REST transport of client libraries such as Spanner, Bigtable, Firestore, and Pub/Sub. That direction belongs in the custom instructions for the scope where Claude uses the connection, worded for example like this:

```text
When you use the Firestore client library, use its REST transport.
```

The checkbox can stay selected while Claude works over REST.